Claude for iOS and Claude for Android are the Claude mobile apps, and both use the same store listing name. On the App Store, Claude for iOS is listed as Claude by Anthropic. On Google Play, Claude for Android is likewise listed as Claude by Anthropic. Instructions written for either app, such as the steps for deleting an account, apply to the app under that listing.